Right 90% of the time was one co-founder's estimate of Claude's results when his five-person team states the end goal and Claude goes and tests. That claim came from Bill Hood of TruckingMBA in Chattanooga, Tennessee. Earnings of $20,000 in a month and a half from professional proposals written with Claude were reported by Dan Ninerell, who founded Modern Classical Chefs in South Jersey, New Jersey. Anthropic heard both accounts during the first leg of the Claude SMB Tour.